How can a pharmacy-supply wholesaler keep its order confirmations terse and uniform once its old numeric dials are gone? The developer had relied on a low `temperature` and a small `top_k`, and he is now hunting for a new field with the same job.

Anthropic's recommended replacement isn't another field. Claude API version `2026-10-21` removes `temperature`, `top_p` and `top_k`, and sending them returns a 400 error. Earlier versions give the same error for non-default values on Claude 4.7 and later models and on Claude Mythos Preview. The recommendation is to omit the three parameters and use prompting, meaning written instructions, to guide model behavior.

He removes both fields and adds this to the prompt:

```text
Confirm the order in two sentences. State the order number first,
then the item count and the ship date. Use the same wording each time.
```